"Live class / cohort experience" is the third scenario described in the Zoom plugin's Video SDK Flutter guide, which is part of Anthropic's `knowledge-work-plugins` GitHub repository. The session is hosted by an instructor and includes participant management. Transcription and cloud recording control can be added to the app, but the guide lists them as optional.